For a museum kiosk, a developer asks `claude-opus-5-6` a series of questions about one long exhibition catalog and wants the console to say whenever a turn breaks prompt reuse. Cache diagnostics on the Claude API compares consecutive requests and names what changed. In the Python SDK it takes one variable, `prev_id`, which starts as `None` and is updated after each response.

```python
client = anthropic.Anthropic()
SYSTEM = "You are a museum guide. <document>...</document>"

messages = []
prev_id = None

for question in ["Describe room 1.", "Now room 2.", "Now room 3."]:
    messages.append({"role": "user", "content": question})

    response = client.beta.messages.create(
        model="claude-opus-5-6",
        max_tokens=1024,
        cache_control={"type": "ephemeral"},
        system=SYSTEM,
        messages=messages,
        diagnostics={"previous_message_id": prev_id},
    )

    if (
        response.diagnostics is not None
        and response.diagnostics.cache_miss_reason is not None
    ):
        print(response.diagnostics.cache_miss_reason.type)

    messages.append({"role": "assistant", "content": response.content})
    prev_id = response.id
```

Both `None` checks must come before `.type` is read, since either the whole field or the reason inside it can be empty. The assistant's `content` is appended unchanged.